`PermissionDeniedError`, raised by Anthropic's Python SDK when calling Claude in Amazon Bedrock, means AWS refused the request with status 403: the credentials sent aren't allowed to make it. Try three fixes in order. First, run `aws sso login`, since the sign-in may have expired, and retry. Second, have your admin check the role's permissions and the account's AWS Marketplace setup. Third, if this is the account's first call to the model, wait 2 minutes after permissions are in place. The model subscription can take up to 2 minutes, and calls may be refused until it completes.